**Identity providers that need more than a client ID**

Two kinds of identity provider call for additional OAuth fields when an administrator sets up a managed MCP server for Claude Desktop. A provider without a published discovery document needs both of its HTTPS endpoints entered together, in **Authorization URL** and **Token URL**. A single-tenant Microsoft Entra app is treated according to its tenant. For GCC High or DoD, **Authorization server** takes `["https://login.microsoftonline.us/<tenant-id>/v2.0"]` and **Tenant ID** stays blank. Any other such app needs **Tenant ID**, with **Scope** filled in alongside it.